**I've got create calls working for Claude Managed Agents, lovely, but now I need the housekeeping side. What does PHP give me for environments and sessions?**

The Claude PHP SDK puts four management methods on `$client->beta->environments`, and session removal on `$client->beta->sessions`. All are beta.

```php
$environments = $client->beta->environments->list();
$env = $client->beta->environments->retrieve($environment->id);
$client->beta->environments->archive($environment->id);
$client->beta->environments->delete($environment->id);

$client->beta->sessions->delete($session->id);
```

`list()` gets your environments, and `retrieve()` fetches one by its `env_...` ID. `archive()` makes an environment read-only while existing sessions continue. `delete()` on an environment works only when no session references it. To remove a session, pass the session's own ID to `sessions->delete()`.